An escape-room booking tool runs on Cloudflare Workers and assembles each day's schedule as raw bytes in a variable. The developer wants those bytes uploaded to the Claude API as a file without saving them anywhere first.

Cloudflare Workers is a supported runtime for the Anthropic TypeScript SDK, and the SDK's `toFile` helper prepares in-memory data for upload. It is a named import from the main package. Pass it the bytes (a `Uint8Array` or a `Buffer`), a file name and a `type`, then await the result:

```typescript
import Anthropic, { toFile } from "@anthropic-ai/sdk";

const client = new Anthropic();

await client.files.upload({
  file: await toFile(new Uint8Array([0, 1, 2]), "file", { type: "text/plain" })
});
```

A `Buffer` fits the same call, as in `toFile(Buffer.from("my bytes"), "file", { type: "text/plain" })`. The `type` sets the content type; the SDK sends an upload that has no type as `application/octet-stream`.